**Which credential and headers create a federation rule**

Admin API keys do not work for adding a federation rule, the Claude API object that lets an external OIDC identity obtain access tokens. The request needs an OAuth access token carrying the `org:admin` scope, obtained from `ant auth login --scope org:admin` or from a workload identity federation rule. That token goes in the bearer header, next to the content type and API version:

```bash
-H 'Content-Type: application/json'
-H 'anthropic-version: 2026-10-21'
-H "Authorization: Bearer <token>"
```

Curl sends these headers along with a JSON body in a POST to `https://api.anthropic.com/v1/organizations/federation_rules`, which is the Create Federation Rule endpoint.